Now and then, a recipe-scaling agent for commercial bakeries returns nothing useful, and its developer cannot tell whether her code broke or the agent went off course. Rerunning requests locally rarely reproduces the problem.

OpenTelemetry traces of the Claude requests help her debug failed or slow runs, since a trace lays out each step as a span. Two partners that can receive them match her situation. Sentry is for debugging broken code and misbehaving agents. Raindrop provides agent monitoring and simulations.

Setting up both kinds of tracing puts a request's SDK and API spans in one trace. She registers a tracer provider with the Anthropic SDK, and an Admin adds a destination in the Claude Console or Admin API. The API side is limited to the Claude API, Claude Platform on AWS and Claude Models on Google Cloud (Anthropic managed).